An enterprise seller worries that asking for a prospect list will fill the shared workspace with duplicates and poor fits. Under the Common Room plugin's prospect skill, nothing is saved or segmented without the seller's approval, and Claude first shows the records, the fields and the segment to be written.

The save sequence has five steps. Claude dedupes by checking each net-new company by domain with `commonroom_list_objects`, marking it as new or already in Common Room. It checks fit against the seller's criteria and the ICP, meaning who the seller's company sells to, and recommends save or skip. It saves the approved records and segments them. Finally it reports what was saved, already existed, added to segment, skipped or failed.